A genealogy assistant on Claude Opus 5.5 searches parish archives through a slow custom tool. The developer has already told Claude that the search is underway, and now the search has come back with no matches. She hunts for a special "done" marker to close things off.

Async tools on the Claude Messages API use a simpler rule. A `tool_result` block with `status: "running"` is a running result, and it is the only kind that leaves the call open. Every other `tool_result` block is a final result, and it ends the call. To finish the archive search, she sends a `tool_result` for that call that reports no matches and omits `status: "running"`.

The rule has a sharp edge. An interim note sent without `status: "running"` is also a final result, so it would end the call early.